**Q: I'm new to the Compliance API. I want to read chats and files as well as the activity log. What credential covers all of that, and where do I get it?**

You need a Compliance Access Key, the key type that gives full Compliance API access. Full access means the Activity Feed (the activity log you mention) plus chats, files, projects, sessions, users, organization metadata, and organization settings. The key is created in claude.ai, not in Claude Console, and the person who creates it must be the primary owner or an organization owner. If you hold neither role, ask someone who does. You can recognize a Compliance Access Key by its format, `sk-ant-api01-...`.